# Default models in Claude Code on Amazon Bedrock, and why teams pin them

Claude Code lets users name a model by a short alias such as `opus` or `sonnet`. On Amazon Bedrock, an alias that nobody has pinned resolves to a built-in default that Claude Code keeps for Bedrock. That default can trail the newest release, and it may be a model that your AWS account can't invoke yet.

Two roles have defaults. The primary model, with no pinning variables set, is Opus 5.6, which appears as `us.anthropic.claude-opus-5-6` in a `us-*` region on the Invoke API. The small/fast model, used for background work such as generating session titles, is Sonnet 5.6 on the Invoke API, for example `us.anthropic.claude-sonnet-5-6` in a `us-*` region. On the Invoke API, your region can hold you on an older version than these.

An Opus default has two consequences. Opus models cost more per token than Sonnet models, so a deployment that never pins a primary model is billed at the Opus rate. Claude Opus 5.6 also carries data retention requirements on Amazon Bedrock, and an administrator should review them before deploying.

When the default isn't available in the account, Claude Code falls back at startup to an earlier or lower-tier model. Fallback doesn't give an administrator a say in which version people run or when that changes. Pinning does: you set the `ANTHROPIC_DEFAULT_*_MODEL` environment variables to specific Amazon Bedrock model IDs, and users move to a new model when you change those values. For that reason, any rollout of Claude Code on Amazon Bedrock to multiple users should pin specific model versions.